The owner of a small appliance-repair site wants her chatbot to stick to her own repair notes and to start each reply with the answer itself.

The Level 2 answer prompt in the Claude Cookbook RAG (retrieval augmented generation) guide, published July 2, 2024, asks for both. It places the question in `<query>` tags and the retrieved passages in `<documents>` tags, followed by the instructions. The Python example sends it to `claude-haiku-5-5`:

```python
prompt = f"""
You have been tasked with helping us to answer the following query:
<query>
{query}
</query>
You have access to the following documents which are meant to provide context as you answer the query:
<documents>
{context}
</documents>
Please remain faithful to the underlying context, and only deviate from it if you are 100% sure that you know the answer already.
Answer the question now, and avoid providing preamble such as 'Here is the answer', etc
"""
```

Deviation from the context is permitted only when Claude is 100% sure that it already knows the answer.